Reading values off Anthropic's charts, a developer at a furniture-sourcing marketplace tries to match them to the DeepResearch Bench II costs that Anthropic lists, hoping to estimate what reusing repeated context would save her research agent.

The charts and the listed figures come from different runs of that research-agent benchmark. The caching and effort charts show October 22, 2026 runs of Claude Fable 5.1, Claude Opus 5.5, and Claude Sonnet 5.5 at the same effort levels, while the listed scores and costs date from November 3. The caching chart re-prices the October requests with every input token at the uncached rate, and the evaluation harness set the cache breakpoints.

The feature she wants is prompt caching, which cuts spend on repeated context without touching quality. She can turn it on, then re-price her own recorded input tokens at the uncached rate, since cache-read prices differ by model.